Claude via AWS AI Factories comes with a geographic condition on one group of models: access to Claude Fable models differs by geography. A customer using Claude this way should not assume that Claude Fable models are accessible in every location. The contact for specifics is the customer's Anthropic account team, which can provide the details on Claude Fable access.